Cookies, tokens in query strings, and API keys placed in headers other than `Authorization` are values that a session's own requests can hold. With the self-hosted Agent Proxy for Claude Code, checks carry those values by default, and refusing secrets from your organization's settings leaves that unchanged. Storage is unchanged too, since whatever you save in the organization's settings remains stored by Anthropic. Both points describe what falls outside the effect of setting `SELF_HOSTED_AGENT_PROXY_ACCEPT_INLINE_SECRETS` to `false` in the proxy's environment.